**Should I keep the "started" block for context once the job completes?**

*Async tools, Claude Messages API. My last `user` message has the first `status: "running"` result for a build. I left Claude's response to it out of `messages`, and the build has since finished.*

Swap it out. In this situation, you replace the first running block with the final result alone. Carry over whatever identifies the work, such as the job ID, because the block that held it is going away. The last message then looks like this:

```json
{
  "role": "user",
  "content": [
    { "type": "tool_result", "tool_use_id": "toolu_01", "content": "Job 58: build succeeded" }
  ]
}
```

Appending a second block for `toolu_01` isn't an option, because a message can contain only one result for each call.